**How long is the pause between retries in the Python client?**

No single fixed delay separates one attempt from the next when the Anthropic Python SDK retries a Claude API request. The wait has two possible origins. A short exponential backoff is the fallback, used when the response gives no instruction about timing. When the response does name a waiting time, the SDK waits that long, and the value comes from the `retry-after` header. Application code does not need to add these pauses for the SDK's built-in retries.